**Which Claude Code releases added hook events in July 2025**

Initializing a new session through a hook became possible in Claude Code on July 28, 2025, when version 1.0.62 delivered the event named SessionStart. Hooks had started receiving the current working directory in their inputs nine days earlier, on July 19, in version 1.0.54, which also brought the event called UserPromptSubmit. Going back to July 10, 2025, release 1.0.48 introduced another event that hook commands could attach to, PreCompact.